"window is not defined" is all the error says. An engineer at a small fitness startup sees it right after adding a prebuilt video call screen to the company's Next.js app, and the page for live classes will not load.

The screen comes from the Zoom Video SDK UI Toolkit (Web). The Zoom plugin, a partner-built Claude plugin in the anthropics/knowledge-work-plugins GitHub repository, lists this message on its UI Toolkit troubleshooting page as an example of SSR or Next.js errors. SSR stands for server-side rendering, in which a page's code runs on the server before it reaches the browser.

According to that page, the fix is to load the UI Toolkit only on the client. The method it gives is a dynamic import placed in a client component, so the engineer moves the toolkit's loading there and keeps it out of the server render.